**`externalKeys`: five verbs, one predefined role, one log type**

`externalKeys` is the IAM resource for an organization's encryption key registrations on Claude Models on Google Cloud (Anthropic managed). It has five permissions, with the verbs `create`, `get`, `list`, `update` and `delete`. `roles/claude.admin` holds all of them, and the other two predefined roles hold none. Each permission authorizes one route under `/v1/organizations/external_keys`. Google Cloud records every one of the five routes in Admin Activity audit logs, including the two `GET` routes.